A psychology graduate student researching how people treat machines is looking for reports of social behavior toward automated support agents. Anthropic's case study of ASAPP contains two observations. Customers talking to GenerativeAgent, ASAPP's automated customer service agent powered by Claude, often asked in the middle of a conversation whether they were speaking with a real person. Customers also said "thank you" to GenerativeAgent at the end. The case study attributes both to how convincing the interaction quality is, and it reports them alongside customers' shift from terse commands to natural conversation within a few exchanges. The student should cite these as claims from a vendor case study, which says "often" without giving a rate and names no Claude model version.